A support team lead's Claude Code mod pops up a brief notice and saves a value when a command finishes. He wants a test that confirms the wording of the notice.

With `claude plugin test`, he registers stubs with `on`, functions that answer the mod's calls in Claude Code's place, each named without the `$.` prefix. Seven calls share one stub, `() => ({ value: undefined })`: `$.command.register`, `$.tool.register`, `$.ui.toast`, `$.ui.log`, `$.ui.status`, `$.ui.close`, and `$.store.set`. For `ui.toast` and `ui.log`, the text is in `e.text`, so his stub can collect it for a later check:

```typescript
const toasts = []
on('store.set', () => ({ value: undefined }))
on('ui.toast', ($, e) => {
  toasts.push(e.text)
  return { value: undefined }
})
```

The wrapper object matters. A stub for a mods API call that returns a bare value fails the test with `returned neither { value } nor { deny }`.